Consider a worker whose IAM policy on Claude Platform on AWS allows only `GetEnvironment`. Its request to `GET /v1/environments/{id}/work/poll` is not authorized, because the HTTP method does not decide the action for this route. The same worker also lacks permission to post to `/v1/environments/{id}/work/{work_id}` or to that work item's `/ack`, `/heartbeat` and `/stop` routes. Polling a Claude Managed Agents environment for work, and those four `POST` calls, all require one action in the `aws-external-anthropic` namespace: `ProcessEnvironmentWork`.